**Q: Our stack is Go, so the eval runner will be too. What files must it emit to match the Claude API skill's JavaScript scaffold?**

A runner in any language other than JavaScript follows the same output contract as `runner-scaffold.mjs`:

- `results.jsonl` rows hold per-case scores, perf and tags.
- `traces/<id>_rep<k>.json` holds the transcript for each case and repetition.
- `errors.jsonl` records failures.
- Variant directories are named `baseline` or `v<N>`, such as `v1` and `v2`.

Take the field definitions from `shared/evals/report/SCHEMA.md`, the skill's field reference. Directory names must match exactly, since the report builder silently ignores something like `variant_a`. Your Go runner also needs the scaffold's behavior, including resume, backoff, a per-case wall-clock ceiling and a harness-integrity gate that only the user re-approves.